**One more question instead of a quiet change of direction**

Going down the wrong branch of a task is more expensive than asking a follow-up question. Say an executor model's retrieved logs implicate a database query while the stronger model recommends rewriting a parser. Dropping the finding without comment would be a mistake, since the stronger model may have given the logs too little weight. The executor should name both positions and ask which constraint breaks the tie. Anthropic's suggested advice-handling block for the Claude Messages API advisor tool (beta, `advisor_20260301`) terms this a reconcile call.